The `ant` CLI gained a way to attach a terminal to a Claude Managed Agents session in version 1.32.0, on September 10, 2026:

```
ant beta:sessions connect
```

Once attached, you can follow the session live, send messages to it, and allow or deny tool calls that are waiting for approval. Passing `--web` serves the Claude Console's session viewer locally and opens the session there instead.